**Data sources behind Adam Ward's Claude Code sales digest? And what makes each message personal?**

Ward connected Claude to BigQuery via MCP. BigQuery is the source of truth for Anthropic's marketing team, and it offers granular insights into data from HubSpot, Clay, and Salesforce. Wanting to start simple, he began with the team's single source of truth for events and webinars. For personalization, he had Claude pull each rep's territory from the CRM along with any relevant account updates communicated in Slack. Claude parses those two together to create the weekly update for that particular rep.